The `thinking-display-titles-2026-12-01` beta header is one of the things a Claude API request needs to receive thinking titles, launched in beta on December 21, 2026, for Claude 4 and later models. Thinking titles are short status lines that tell users what Claude is working on while it thinks, and they come in place of the thinking summary. The request must also be a streaming request and must set `thinking.display` to `"titles"`:

```json
{
  "thinking": { "display": "titles" }
}
```